Where code runs decides how it should authenticate to the Claude API. For a CI pipeline or a server with an identity provider, the method to set up is Workload Identity Federation. A developer building and testing locally has two options: an API key, or a sign-in through the `ant` command-line tool. The second is the recommended one, and the command for it is `ant auth login`.